**Q: Can I create or edit billing accounts through the Zoom Phone API, or only look them up?**

Only lookups are listed. The Zoom Phone API reference in the partner-built Zoom plugin of Anthropic's knowledge-work-plugins repository (`skills/rest-api/references/phone.md`) gives the Billing Account tag two operations, and both are read-only GET requests under the base URL `https://api.zoom.us/v2`:

```
GET /phone/billing_accounts
GET /phone/billing_accounts/{billingAccountId}
```

The first, with operation ID `listBillingAccount`, lists billing accounts. The second, `GetABillingAccount`, gets the details of the billing account named by `billingAccountId`. The two operation IDs differ in capitalization: one starts with a lowercase letter and the other with an uppercase `G`.